**`.claude/plugin-name.local.md`**

`.claude/plugin-name.local.md` is the path of a Claude Code plugin's settings file in the pattern documented by the plugin-settings skill, which belongs to the plugin-dev toolkit in anthropics/claude-plugins-official. The `.claude/` directory sits under the project root, and `plugin-name` is replaced by the plugin's own name. The file combines YAML frontmatter with a markdown body and holds per-project configuration and state.

```
project-root/
└── .claude/
    └── plugin-name.local.md
```